# Two Dictionaries: The State a Workflow Client Keeps

A Python client that follows workflow runs in Claude Managed Agents (beta, `managed-agents-2026-04-01`) needs little state. A workflow run executes a program that the agent wrote to coordinate many agents, and it moves through named phases. One dictionary records which runs are open, and another records phase names.

```python
open_runs: dict[str, str] = {}
phase_names: dict[tuple[str, str], str] = {}

def track(event) -> bool:
    """Returns True when the work is done."""
    match event.type:
        case "workflow_run.created":
            open_runs[event.workflow_run_id] = event.name
            for phase in event.phases:
                phase_names[event.workflow_run_id, phase.id] = phase.name
        case "workflow_run.phase_started":
            phase_id = event.workflow_run_phase_id
            print(phase_names.get((event.workflow_run_id, phase_id), phase_id))
        case "workflow_run.status_ended":
            open_runs.pop(event.workflow_run_id, event.workflow_run_id)
        case "session.status_idle":
            return event.stop_reason.type == "end_turn" and not open_runs
    return False
```

**`phase_names`** is filled from the `phases` list on `workflow_run.created` and keyed by the pair of run ID and phase ID. A `workflow_run.phase_started` event identifies its phase with `workflow_run_phase_id`. The API doesn't guarantee that this ID matches an entry in `phases`, so the lookup prints the raw ID when it finds no name.

**`open_runs`** gains an entry at creation and loses it at `workflow_run.status_ended`. An empty dictionary satisfies the first half of the completion rule: every run that you saw created has ended. The idle branch checks the second half, a later `session.status_idle` with `end_turn`.

The function leaves out one part of that rule. The idle must not be the result of your own request. A client that interrupts the session has to disregard idles until it has sent another `user.message` or `user.define_outcome`.